**Is there a "log in with Claude" option I can add to my own app?**

*Lots of my users already have Claude accounts. Can they use those instead of creating yet another username with me?*

Yes. The feature is called Sign in with Claude, and it lets people both sign up for your app and sign in to it with their Claude account. It covers new users creating an account as well as returning users logging back in.

Keep in mind that signing in with Claude is in beta. Setup happens through an OAuth app that you create in the Claude Console, and Claude acts as the OpenID Connect provider, meaning it is the service that tells your app who the person is.